One hook, named `register.tsx`, is the only included component that the Claude marketplace names for the companion of the Abo Fles plugin. That companion is Abo Fles Pane, which places a pane next to the chat and depends on the Abo Fles plugin. The label Hook is the component type that the listing attaches to `register.tsx`.